**Q: Our company runs Claude through Microsoft Foundry. How would I stop web search from pulling in a couple of sites we don't trust, and does it need a particular model?**

Use the Messages API and set `blocked_domains` on the `web_search` tool in the request, listing the hosts that the tool must never reach. If you would rather name the only permitted hosts, use `allowed_domains` instead. The `web_fetch` tool takes the same fields.

No particular model is needed: on Microsoft Foundry, web domain restrictions are Available for all models through the Messages API. It is the only API listed for the feature on that platform. Managed Agents, which supports these restrictions in Beta on three other platforms, is not listed for Foundry.